**Less arguing, more unfinished work**

Suppose a request to Claude Opus 5.6 has several parts and a safety classifier stops the response. An application can make the model less inclined to contest the stop, but in Anthropic's testing the same step raised the chance that remaining parts went undone. Further `stop_reason: "refusal"` responses also stay possible as long as the conversation keeps the refused request, until its context is reset. These are the tradeoffs of Anthropic's sample refusal note, which tells the model about the stop in a `user` message.